A data-analysis assistant adds a tool mid-conversation whose `type` is a dated version string that requires its own beta header. After the task finishes, the app withdraws the tool, and the developer's header logic, which looks only at currently active tools, stops sending that header.

That logic is wrong for tools defined by value under the Claude API beta `inline-tools-2026-09-15`. The definition was sent inside a `role: "system"` message as a `tool_addition` block, and it stays in the history after the tool is replaced by a new definition or withdrawn with a `tool_removal`. A beta header that the dated tool `type` needs therefore goes on every later request of the conversation.

He changes the logic to collect headers from every definition ever sent in that conversation. Deleting the old definition message is no shortcut, since that is an edit to the history under the preserved-thinking prefix check.